The source type `"scim"` marks an RBAC Group that was provisioned by an identity provider. The Claude API cannot modify the membership of such a group. As a result, Add RBAC Group Member (`POST /v1/organizations/rbac_groups/{rbac_group_id}/members`), the endpoint that adds a User to an RBAC Group, cannot add anyone to a `"scim"` group. The endpoint is part of the RBAC Groups API, which only Claude Enterprise organizations can use.